**Every Claude-on-Bedrock sample I've seen has `<access key>` placeholders in the constructor. My keys already sit in `~/.aws/credentials`. Must I copy them into code?**

No. The key arguments are optional in both the Python and the TypeScript `AnthropicBedrock` client. Either one can authenticate to Amazon Bedrock through the default AWS credential providers, which include the `~/.aws/credentials` file and the `AWS_ACCESS_KEY_ID` and `AWS_SECRET_ACCESS_KEY` environment variables.

```python
from anthropic import AnthropicBedrock

client = AnthropicBedrock(aws_region="us-west-2")
```

```typescript
import AnthropicBedrock from "@anthropic-ai/bedrock-sdk";

const client = new AnthropicBedrock({ awsRegion: "us-west-2" });
```

Both snippets still set the region. That matters most in TypeScript, where the SDK doesn't read `~/.aws/config` for the region.